Intermediate tool outputs can be kept out of a Claude Platform conversation's history entirely. This happens when the calls are made from inside Anthropic's code execution sandbox by a single script that Claude emits. Five functions, for example, are invoked by that one script, replacing five separate roundtrips of `tool_use` (Claude's request to call a tool) and `tool_result` (the tool's returned output). Developers get this behavior through programmatic tool calling.